**Seeing which telemetry destinations an organization has**

An administrator who wants an inventory of an organization's telemetry destinations on Claude Platform can get one from a single read request. The results arrive ordered from newest to oldest, and they can optionally be restricted to destinations covering a chosen set of workspaces. The request is a `GET` to `/v1/organizations/telemetry_destinations`, which the Claude API reference names List Telemetry Destinations and groups with its beta organization endpoints.